# How to Set Up Zoom Virtual Agent in an iOS Web View

These steps follow the `virtual-agent/ios` skill of the partner-built Zoom plugin for Claude, found in Anthropic's knowledge-work-plugins GitHub repository. The skill describes an integration model and a short list of rules that it calls hard guardrails.

**1. Prepare the configuration script.** The app supplies its configuration to the web page by injecting `window.zoomCampaignSdkConfig`. The skill specifies `WKUserScript` as the means of injection.

**2. Finish registration early.** A hard guardrail governs timing: "Register scripts and handlers before web interaction." The injected script and the app's message handlers both fall under this rule, so complete their registration before any interaction with the web content takes place.

**3. Load the campaign.** Open the campaign URL in a `WKWebView`, which is the web view that hosts Zoom Virtual Agent inside the app.

**4. Decide where links open.** The skill places URL behavior in navigation delegates. It lists three destinations that a delegate can choose among:
- in-app,
- `SFSafariViewController`,
- the system browser.

**5. Check downloads.** Another hard guardrail is to handle iOS 14.5+ download behavior. The skill attaches the condition "where needed", so this step applies when the integration calls for it.

For more detail, the skill links to companion files: `concepts/webview-lifecycle.md`, `examples/js-bridge-patterns.md`, `references/ios-reference-map.md` and `troubleshooting/common-issues.md`.